A yoga instructor who runs her bookings by phone wants to change her recorded audio by typing text, rearrange the buttons on her desk phone, choose which number shows when she calls out, and stop one persistent caller. A contractor building this on Zoom Phone checks the classic OAuth scopes reference in the Zoom plugin (anthropics/knowledge-work-plugins), which lists the APIs tied to each permission.

All four wishes fall under `phone:write`. Audio has "Add audio items", "Update an audio item", "Delete an audio item" and "Add an audio item for text-to-speech conversion". Line keys have "Batch update line key position and settings information" and "Delete a line key setting." Caller ID has "Add phone numbers for users' customized outbound caller ID" and a matching API to remove them. Blocking has "Add an extension's inbound block rule" and "Delete an extension's inbound block rule".